**Q: I bounce between the terminal, VS Code, the desktop app and remote sessions all day. Where can Claude Code actually publish artifacts from?**

Most of those work. Artifacts, the interactive pages Claude Code publishes to claude.ai, can come from the Claude Code CLI, the VS Code extension, the Claude desktop app version 1.13576.0 or later, or a cloud session. Two more surfaces have extra conditions. Claude Tag sessions can publish when both Claude Tag and artifacts are enabled for the organization. Sessions served by `claude remote-control` can publish when you started the session yourself, which requires Claude Code v2.1.281 or later. The plan, authentication, model provider, organization policy, and encryption key requirements still apply on every surface.